# Troubleshooting: a long Claude Code task that went wrong while you were away

These entries cover Remote Control, where the session runs on your machine and you steer it from a phone or browser, and cloud sessions, which run in a cloud VM built from a fresh clone of your repository.

## The Remote Control session is offline, but the computer is on

**Cause:** The terminal app was quit, or the `claude` process was stopped. A powered-on computer is only one of two requirements. If you turn on Remote Control, quit the terminal, and open the Claude app on the train, you find the session offline.

**Prevention:** Leave both the terminal and the process running, and open the session in the Code tab of the Claude app before you go.

## The cloud session is running, but Claude can't find your recent commits

**Cause:** The commits were never pushed. Suppose three commits sit on your laptop, the GitHub repository has the Claude GitHub App installed, and you start the session from the terminal and shut the lid. The session continues, yet its clone lacks that work, so a request to write tests for it can't be met.

**Prevention:** Run `git status` and push what the task needs before running `claude --cloud`. Claude Code uploads your local repository only when it has no git remote or the Claude GitHub App isn't installed on it.

## The cloud conversation is back, but the test run has vanished

**Cause:** The session stopped after a period of inactivity, and its VM was reclaimed. Reopening a stopped cloud session restores the conversation history. Background work that was still in progress, such as a long test run, doesn't come back.